**Q: I've practiced regulatory law for years. Why does a setup wizard bother second-guessing the citations and thresholds I give it?**

The reason is propagation. In Anthropic's regulatory-legal plugin, from the claude-for-legal repository, the cold-start interview writes your answers into the plugin's CLAUDE.md configuration file. The skill explains that a wrong fact written into CLAUDE.md propagates into every future output, since each digest, diff and gap report reads from that configuration.

So the skill has Claude verify user-stated legal facts, where it can, before they are saved, and it describes catching an error at this stage as "one of the highest-leverage moments in the product." When there is a conflict, Claude asks you to confirm which version goes in the profile.